Five seconds of audio per chunk is the suggested place to begin when a browser uploads microphone recordings piece by piece for transcription, and anything from 5 to 10 seconds is considered acceptable. Two to three chunks may be in flight concurrently. These are the recommended starting values for pseudo-streaming to Zoom Scribe, which is file-oriented, as given in the Scribe skill of the partner-built Zoom plugin in anthropics/knowledge-work-plugins. That skill does not treat the approach as the preferred production design for live audio.